Tomás, a computer science student, is starting an empty C++ project for a video calling assignment on Windows. He needs to know which files to include at the top, and whether a JSON library is part of the requirement.

The Zoom plugin's Session Join Pattern example, in Anthropic's knowledge-work-plugins repository, includes three Zoom Video SDK headers and then declares the SDK's namespace macro:

```cpp
// SDK headers
#include "zoom_video_sdk_api.h"
#include "zoom_video_sdk_interface.h"
#include "zoom_video_sdk_delegate_interface.h"

// JSON parsing (optional - for config file)
#include <json/json.h>

USING_ZOOM_VIDEO_SDK_NAMESPACE
```

The `<json/json.h>` header is marked optional. The example uses it only to parse its config file, `config.json`, which holds the token, session name, password and user name. Above these lines, the example also includes `<windows.h>` and standard headers such as `<iostream>`, `<fstream>`, `<string>`, `<thread>` and `<chrono>`.